Devon works the help desk at a regional retailer. An employee says that Claude asked her to sign in again this morning, and Devon wants to check whether her account was signed out beforehand.

Sign-outs appear in Anthropic's Compliance API activity feed as `user_logged_out`, returned as the `UserLoggedOut` object. It records that a user signed out of one session or of all sessions; the same type covers both cases.

```
GET /v1/compliance/activities?activity_types[]=user_logged_out
```

Devon reads `actor` to find the employee and `created_at`, when present, for the time. Some sign-out activities apply to several organizations, and the feed records a copy for each one with its own `id`. A key restricted to one organization returns that organization's copies, while a key for the parent organization never returns copies.